**Contract reviewer's notes on EFS for employee use of Claude**

These notes are for whoever checks agreements before a company that offers Enterprise Frontier Safeguards (EFS) to its customers extends EFS to its own employees.

*Which terms apply.* Employees use Claude through the internal organization, which is separate from the one carrying customer traffic and can receive EFS under the same EFS terms. The feature is in beta. It is available under the company's agreement with Anthropic, for example the Internal use only terms, the Commercial Terms of Service (https://www.anthropic.com/legal/commercial-terms) and the Service Specific Terms (https://www.anthropic.com/legal/service-specific-terms).

*What a BAA does not do.* Accepting the terms on Claude Platform opens EFS only to organizations that process no protected health information (PHI). Signing a Business Associate Agreement (BAA) with Anthropic leaves that limit in place.

*A statement to withhold.* Where the company has a BAA and also Legacy Zero Data Retention (ZDR), nobody should confirm that the current organization is PHI-free. This covers confirmations in the Verification Portal and confirmations given through the account team. EFS belongs in a new organization in that situation.

*A setting to leave alone.* HIPAA readiness has to stay off for the internal organization. Enabling it is one-way, and it makes the organization ineligible for EFS.

*A program to ask about.* The link between the internal and customer-traffic organizations can't be undone, and it can exclude the company from some access levels of the Cyber Verification Program. If an application is planned, the Anthropic account team should be consulted before anyone links.